The `demand-received` skill belongs to the litigation-legal plugin, also called the Litigation Counsel plugin, in Anthropic's claude-for-legal GitHub repository. Its job is to triage an inbound demand letter. The skill extracts fields from the letter, cross-checks the company's portfolio of matters, assesses the merit of the demand, and presents response options along with a recommendation. If escalation is warranted, it hands the work off to one of two other skills, `matter-intake` or `demand-intake`.